Non-hosts must request permission to record a meeting locally, according to the Windows Meeting SDK guide in the partner-built Zoom plugin. The example finds the app's role through the participants controller:

```cpp
IUserInfo* myInfo = g_participantsController->GetMySelfUser();
if (myInfo && myInfo->IsHost()) {
    attemptToStartRecording();
}
```

Hosts go straight to `attemptToStartRecording()`. Everyone else runs the permission helper `canStartRecording()`, and when it returns false they wait for `onRecordPrivilegeChanged`, the listener callback that reports a change in recording privilege. This branching lives in the function `onInMeeting(IMeetingService* meetingService)`.